**Python snippet for an organization-wide plugin setting? Any side effects?**

In the Anthropic Python SDK, the Claude Enterprise Plugins API call takes `"organization"` as the target, plus the plugin ID and the installation preference:

```python
client = anthropic.Anthropic()

setting = client.organization.plugins.installation_settings.update(
    "organization",
    plugin_id="plugin_01Hq3vX8kZcN2mB7pR4tY9wL",
    installation_preference="required",
)

print(f"plugin_id: {setting.plugin_id}")
print(f"installation_preference: {setting.installation_preference}")
```

The returned object exposes `plugin_id` and `installation_preference`. Use an Enterprise Admin API key with `write:plugins`, created in the organization that holds the plugin.

There is one side effect: the plugin stops inheriting its marketplace's default installation setting. Removing the organization-wide setting later returns it to that default. Groups with their own setting keep it, because a group's value replaces the organization's for its members.